**Q: Which details should I have ready before asking the competitive-analysis skill in anthropics/financial-services for a deck?**

A: The `competitive-analysis` skill in Anthropic's anthropics/financial-services repository has Claude settle four points at the start. Scope comes first: one target company with competitors around it, or a side-by-side of several companies with no protagonist. Next is the competitor set. Named companies are used exactly, and if you say "the usual suspects", Claude proposes a set for you to confirm. Third is audience and depth, meaning a quick read or a full primer, which decides whether market sizing, industry economics and history are needed. Last is investment context: bull/base/bear scenarios and signposts, which are skipped when the deck is a strategic review rather than an investment thesis.